`ca.pem` reaches a self-hosted Claude Managed Agents server by a different route on each install type. The file is the certificate of your own certificate authority, needed when that authority signed a Model Context Protocol (MCP) host's certificate. On Kubernetes it travels in the ConfigMap that `server.trustedCA.configMapName` names. On Docker Compose it is supplied through the file that `SSL_CERT_FILE` in `.env` names. On both, provide it first, then allow the host and apply that change.